**The oracle-plus-null pair and its cost**

The oracle-plus-null pair is a two-run test of a Claude API eval harness. The oracle (reference answers, or a variant that should score near 100%) ought to pass, and the null baseline (empty output, a constant answer, or the majority class) ought to fail. Both runs together take minutes. Done before the first full pass, they catch most wiring bugs before those bugs cost a full pass.